**Body parameters of Create Federation Rule**

The beta Claude API endpoint `POST /v1/organizations/federation_rules` requires five body parameters: `issuer_id`, `match`, `name`, `oauth_scope` and `target`. Five others are optional: `applies_to_all_workspaces`, `attributes`, `description` (2000 characters at most), `token_lifetime_seconds` and `workspace_id`. One exception applies: `workspace_id` must be sent unless `applies_to_all_workspaces` is true.

```json
{
  "issuer_id": "fdis_01SDCCSbTxrXDpWc1phhtcfK",
  "match": {
    "claims": {
      "event_name": "push",
      "ref": "refs/heads/main",
      "repository_id": "123456789",
      "repository_owner_id": "987654321"
    }
  },
  "name": "prod-deploy-pipeline",
  "oauth_scope": "workspace:developer",
  "target": {
    "service_account_id": "svac_01SDCCSbTxrXDpWc1phhtcfK",
    "type": "service_account"
  },
  "workspace_id": "wrkspc_01AbCdEfGhJkLmNpQrStUvWx"
}
```